**An unserved upload changes what an administrator's save does**

Picture a Claude Enterprise plugin whose served version was last picked in claude.ai. Your pipeline uploads a build through the Plugins API, and nobody promotes it. An administrator then saves a version in claude.ai. That save is only stored, because the newest version before it was neither served nor waiting for a scan. Without your upload, the save might have gone live unchosen, leaving `served_version_pinned` at `true`. Had the version last been picked through the API, the save would be held regardless. The deciding factors are the pin's origin and the previous newest version.